**Q: Can a slash command take input in the Claude Agent SDK, or is it always the same fixed text?**

It can take parameters. A custom slash command is a prompt template stored as a markdown file in `.claude/commands/`, and its prompt supports two kinds of placeholder:

- `$ARGUMENTS` stands for the full argument string.
- `$1`, `$2` and so on stand for positional arguments.

The user supplies the values after the command name in the query. In Python, with `agent` as an open `ClaudeSDKClient`:

```python
await agent.query("/slash-command-test this is a test")
```

Here the full argument string is `this is a test`. Use `$ARGUMENTS` when the prompt needs the whole input in one place, and use the numbered forms when separate arguments belong in different parts of the prompt.